**Using the MCP connector on Microsoft Foundry? The admin switch isn't there**

Microsoft Foundry supports Claude's MCP connector in beta, but it is not among the platforms that give organizations a setting to disable the feature. Just three do: Claude Platform on AWS, Claude Models on Google Cloud (Anthropic managed), and the Claude API. Even on those, the admin's control stops at the connector, so Model Context Protocol (MCP) clients that developers operate themselves are untouched. The setting with these limits is named **Allow access to the MCP connector**.